# Design note: what the connector page can't do to a bundle's credential

In Claude Tag, a connector's credential is either added directly or held by a bundle, a group of access listed on the **Bundles** tab and applied to Slack workspaces or channels together. The **Set by** column in the connector page's **Access from** table tells the two apart: it reads **Here** for a directly added credential and names the bundle otherwise. Admins (the **Owner** role or the **Claude Tag Admin** permission) should know four consequences before placing credentials in bundles.

**Placement.** If a bundle holds the credential together with other access, such as other connectors, **Assign access** on the connector's page can't add that credential to a place or remove it from one.

**Attachment.** Under **Assign access**, each row's **Access** picker shows the connector's own credentials and then every bundle that holds one of its credentials. Picking a bundle doesn't extract one credential from it. It attaches the bundle at that place with all its contents. If a bundle holds both Sentry and PagerDuty credentials, choosing it from the Sentry page brings PagerDuty to that channel as well.

**Removing one credential.** A row's **⋮** menu offers **Edit**, **Rotate secret** where the credential type supports it, and **Remove credential**. The last item is absent when **Set by** names a bundle, and the credential has to be removed on that bundle's page.

**Removing the connector.** **Remove connector**, in the menu at the top of the connector's page, removes the connector and all its credentials. When a bundle holds one of those credentials, delete it on the bundle's page first, then remove the connector.